**Q: For my Zoom Meeting SDK app on Windows, I was planning to wait until I'm fully in the meeting before creating the Custom UI manager and video container. That's the right moment, isn't it?**

That is too late, according to the Windows Custom UI example in the partner-built Zoom plugin (anthropics/knowledge-work-plugins). Create the Custom UI at CONNECTING, not at IN_MEETING, because the SDK needs the video container ready before it starts rendering. In practice, when `onMeetingStatusChanged` fires with `MEETING_STATUS_CONNECTING`, the example creates the window, calls `CreateCustomizedUIMgr` and then calls `CreateVideoContainer`. The later status, `MEETING_STATUS_INMEETING`, is where it creates the individual video elements and subscribes to participants.